`from_shared` is the block type that pulls registered content into a document in `lesson.json`, the lesson file of Anthropic's `k12-lesson-plan-creation` skill. Content that appears on more than one page is registered once in the `shared` registry under a key the author chooses, then pulled in by that key so the pages cannot drift apart:

```json
{"type": "from_shared", "key": "p1"}
```

Each key is pulled only once within a single document. Adding `"label": "1"` to the block renders the pulled text as a numbered item on one line. Content found on only one page can be written inline.